A tenant administrator in Claude for government may find that a billing account's pool holds too few seats for its organizations, or that it lacks a seat tier they want. The Seats page of the tenant admin portal divides the seats that the pool already has. To enlarge the pool or get a new tier added, the administrator contacts Anthropic.